An aquarium-equipment maker organizes its GitLab projects in nested folders. The pump controller's code sits at a path like `acme/firmware/pump-controller`, where `firmware` is a subgroup of `acme`. The developer wants an agent to work on it and has already added the GitLab host to `git.allowed_hostnames`, the list of Git hosts that the server permits.

The obstacle is the shape of the URL. In self-hosted Claude Managed Agents, a repository URL has one owner and one repository name. The subgroup adds a third path part, so a repository in a GitLab subgroup can't be used, regardless of what the allowed hosts are.

A path like `acme/pump-controller` has the required form. If the maker moves the project directly under its top-level owner, the session must use the new URL, because the server refuses redirects from an old address.